To browse or retrieve TestDino audits that were submitted earlier, Claude uses a `list` or `get` action on the TestDino MCP server. Both the current tool and the legacy tool take these action values:

```text
get_audit_report   action: "list" or action: "get"
test_audit         action: "list" or action: "get"
```

Looking up past audits this way is the fifth and last step of the preferred flow in the TestDino plugin's `testdino-audit` skill.